**Runbook: retiring an environment that scheduled deployments depend on (Claude Managed Agents, beta)**

Use these steps when replacing an environment with a self-hosted one while scheduled deployments are active. A scheduled deployment creates a session each time its cron schedule fires. Archiving an environment makes it read-only with no unarchive: existing sessions continue, and new sessions cannot reference it.

**Step 1: quiet the schedules.** Call `POST /v1/deployments/{deployment_id}/pause` for each affected deployment. Scheduled triggers are suppressed and the action can be reversed. Manual runs remain allowed, so tell colleagues to hold off on them.

**Step 2: create the replacement.** `POST /v1/environments` creates an environment. For the self-hosted type, the `config` has a single field:

```json
{"type": "self_hosted"}
```

Do not copy `networking` or `packages` from the old definition, since those settings do not apply to self-hosted environments.

**Step 3: archive the old environment last.** Send `POST /v1/environments/{environment_id}/archive` only when nothing needs to start new sessions on it.

**Step 4: look for stragglers.** Each trigger attempt leaves a `deployment_run` record. List only the failed ones per deployment, and page through all results:

```http
GET /v1/deployment_runs?deployment_id=<id>&has_error=true
```

A failed record carries an `error.type`. After this change, `environment_archived_error` is the value to watch for. Other examples are `agent_archived_error`, `vault_not_found_error` and `session_rate_limited_error`, and the list is not exhaustive, so log whatever value arrives.

All raw requests here need the header `anthropic-beta: managed-agents-2026-04-01`.